The catalogue team at a regional museum has an agent that renames scanned photographs and searches accession records. Its developer has tried `claude-opus-5-6` and wonders whether an older model, such as `claude-sonnet-4-6`, would get her a finished, non-beta version of the same file and shell abilities.

Switching would change nothing about release status. Those abilities come from the agent toolset in Claude Managed Agents: the built-in `bash`, `read`, `write`, `edit`, `glob`, `grep`, `web_fetch` and `web_search` tools that Claude can use autonomously within a session. The agent toolset is in beta on every model, old or new. She can pick a model on other grounds, enable the tools with `agent_toolset_20260401` when creating the agent, and use the required beta header `managed-agents-2026-04-01`. If the museum runs on Amazon Bedrock, `web_fetch` and `web_search` are not available there.